**The index on `imap_uid`**

The index on `imap_uid` improves lookup performance for IMAP operations in the database of the email-agent demo, which is part of the anthropics/claude-agent-sdk-demos repository. `imap_uid` is the column of the `emails` table that stores IMAP server UIDs, the identifiers of messages on the mail server. The IMAP operations that the column enables include star, archive and mark as read.